Instructions kept in the home directory, namely `~/.claude/CLAUDE.md` and the rule files matching `~/.claude/rules/*.md`, reach a Claude Agent SDK agent when its setting sources contain `"user"`. A different value governs `CLAUDE.local.md`: copies of that file in the working directory or in the directories above it load when the list contains `"local"`. TypeScript names the list `settingSources`, and Python names it `setting_sources`. An explicit list of only `["project"]` therefore leaves both groups of files unloaded.